**A colleague claims our old CLAUDE.md rules could actually hold Claude Code back after a model upgrade. Is that a real thing?**

Your colleague is right, according to Anthropic's article "How Claude Code works in large codebases". Instructions written for your current model can work against a future one. Guidance in CLAUDE.md, the context file Claude reads automatically, that helped with patterns a model struggled with may turn out unnecessary, or actively constraining, when the next model ships. Anthropic illustrates this with a rule telling Claude to break every refactor into single-file changes. Such a rule may have kept an earlier model on track, but it would stop a newer one from making coordinated cross-file edits that it handles well.